Was a PDF classified as Confidential when a member added it to a claude.ai chat? For Claude Enterprise organizations, a beta feature of the Compliance API answers that kind of question for PDF, Excel, Word, and PowerPoint files uploaded to chats or projects. It shows the Microsoft Purview Information Protection sensitivity labels (MIP labels) as they stood when the upload happened. Some organizations are left out, including those with zero data retention or a HIPAA-ready Enterprise plan. Where the information is available, it arrives in `purview_sensitivity_labels`.